**Q: Are tasks still an experimental part of core MCP? And who chooses whether a call becomes a task, me as the client or the server?**

They're no longer in the core. Model Context Protocol (MCP) specification revision 2026-07-28 moved experimental tasks out of the core protocol and into an official extension whose identifier is `io.modelcontextprotocol/tasks` (SEP-2663). In the redesigned extension, the server decides when to return a task handle. The client's part is to declare the extension in the capabilities of the request, since servers return task handles to clients that have declared it there. Once you hold a task, you poll it with `tasks/get` and send input to the server with `tasks/update`.